**From a model's finding to a verified fix**

Checking a finding against the running application, confirming that it is reachable in practice, tracing its root cause, remediating it and verifying that no one exploited it beforehand: these were the steps engineers carried out on an authentication flaw described in Anthropic's October 6, 2026 article. The engineers worked at Comcast, and the finding they were following up had come from Claude Mythos Preview.